**Reusing one reference number for a repeated passage**

If a Claude API response cites the same passage of the same document more than once, a tidy display shows the same number each time instead of listing the quote twice. Matching on both the title and the quoted text achieves this, and identical wording from two differently titled documents still gets separate numbers. The Claude Cookbook's `visualize_citations` function builds such a combined string in Python and stores it in a dictionary as `citation_key`. The fragment below runs for each `citation` of a text block:

```python
doc_title = citation.document_title
cited_text = " ".join(citation.cited_text.split())
citation_key = f"{doc_title}:{cited_text}"
```